`k12-lesson-plan-creation` is Anthropic's skill for creating new K-12 lessons, and its description also lists what it is not for. It should not be loaded for grading, a rubric, assessment feedback, a quiz or a standards lookup; Claude is told to answer those directly. Passage rewrites are outside its scope as well. Differentiating a lesson that already exists belongs to a different skill in the same repository, `k12-lesson-differentiation`.